Developers at a retail company connect Claude Code to outside tools in whatever way they like. Ines, the platform administrator, wants a short approved list, and she is tired of walking each new hire through connecting the same three servers by hand.

Those connections are MCP (Model Context Protocol) servers, and Claude Enterprise gives admins two controls over them. The `allowedMcpServers` and `deniedMcpServers` settings control which MCP servers Claude Code may use, so Ines can name what is permitted and what is refused. The `managed-mcp.json` file deploys pre-approved MCP servers org-wide, which removes the manual setup. On Claude Console/API neither control has a native UI, and settings have to be pushed to developer machines through MDM such as Jamf or Intune, or through config management such as Ansible or Puppet.